**When teachers fill in the pK-12 Train the Trainer workbook, where do their answers end up?**

They remain with the person who typed them. In the learner workbook from Claude Academy's AI Fluency for pK-12 Train the Trainer kit, each learner's responses stay on that learner's own device. If you email the fillable HTML copy to ten colleagues, what each of them writes in the warm-up reflection, the delegation matrix or the closing commitment is kept on the device that colleague used. This holds for each learner individually, so you can tell your group as much when you hand out the workbook.